Two memory-curation jobs in Claude Managed Agents can read the same store and the same transcripts yet be charged under different price lists. If one runs on Claude Sonnet 5.6 and the other on Claude Fable 5.2, the first is billed at the standard API token rates of Claude Sonnet 5.6 and the second at those of Claude Fable 5.2. These research preview jobs are dreams, and the rate that applies comes from the model selected for each dream.